`AgentToolContext.max_image_base64_bytes` is the example that the CLAUDE.md guide in anthropics/anthropic-sdk-python gives of an acceptable client-side cap. The guide counts validating what the API already validates as a common mistake and says to let the server reject media types and lengths. A cap is allowed when the client needs one for its own safety, provided that it is configurable as this setting is. `None` is the only off-switch.